**How does the company name I type end up inside the prompt for `/competitive-analysis` in the research-agent demo?**

It arrives through the placeholder `$ARGUMENTS`. In Anthropic's anthropics/claude-agent-sdk-demos repository, the research-agent demo's `competitive-analysis.md` command file opens with frontmatter, a metadata block between `---` lines, and the prompt body follows:

```markdown
---
description: Perform competitive analysis on companies or products
argument-hint: "<company or product name>"
---

Perform a comprehensive competitive analysis on: $ARGUMENTS
```

The frontmatter has two fields. `description` states what the command does, and `argument-hint` shows the kind of input expected, a company or product name. In the first line of the body, `$ARGUMENTS` stands for the user's input, which becomes the subject of the analysis.